**Could five volunteers in our Claude Enterprise organization pilot a customer-managed key while everyone else carries on as usual?**

Not inside the same organization. On Claude Enterprise, a customer-managed encryption key (CMEK) covers the organization as a whole, and only one key can be added. Adding it turns off or changes some features for every user, so your five volunteers and all of their colleagues would feel the effects together.

There is also no way back afterward: the key can't be removed from the organization or swapped for another. For a pilot, use a separate organization and add a Google Cloud KMS key there. Before you add a key to the main organization, find out which features turn off or change.